A newsroom's tooling developer built a ticket form for Claude changes that his scripts can't make. Tickets keep landing with people who lack permission, most recently a request to delete a configuration applied to channels by name.

Routing should follow the claude.ai roles for Claude Tag Bundles, the configurations that hold instructions, repositories, plugins, credentials, and domain entries. The Claude Tag API (beta, Claude Enterprise organizations only) can't change some Bundles' contents, so those edits need the right person.

* Organization owners and Claude Tag admins create, edit, and delete Bundles.
* Only an organization owner can delete a Bundle that a channel rule applies. A channel rule applies a Bundle to channels by name.
* Channel managers and on-call members can make limited changes to some Bundles.

The stuck deletion involves a channel rule, so it goes to an organization owner. A Claude Tag admin can't delete that Bundle.